**Q: Setting up Claude on a Google cloud platform from Java. I've searched all through `com.anthropic` for `GoogleCredentials` and can't find it. Which package do I import from?**

You won't find it under Anthropic's namespace, because the class lives in `com.google.auth.oauth2`:

```java
import com.google.auth.oauth2.GoogleCredentials;
```

For the rest of the setup, the Anthropic Java SDK expects the platform's artifact next to `anthropic-java`, with both at the same version. The Google options are `anthropic-java-vertex` for Vertex and `anthropic-java-google-cloud`, a beta artifact for Claude Models on Google Cloud (Anthropic managed). Client types such as `AnthropicClient` still come from `com.anthropic.client`.